Resolving `` `tool_result` blocks must come before other content ``, a 400 error of the Claude Messages API, depends on the location of the offending text or image relative to the late result. A late result is an async call's `tool_result` that follows its running result.

* **Same `user` message:** move that message's `tool_result` blocks ahead of the content.
* **Its own `user` message, right before the late result:** move the content after the results, or drop it.

The second case exists because the API merges consecutive `user` messages.